**Storing a trace ID as the link to an agent session**

*My plan: save the OpenTelemetry trace ID when I first message a Claude Managed Agents session, and use it later as the "view everything" link in our admin tool. Any catch?*

Yes, that link can miss part of the session. The spans of one session aren't guaranteed to share a trace. If your application sends a later request from a new root trace, for example, those spans land in that other trace. A session can also hold more than one thread when multiagent orchestration is on.

Build the link on span attributes instead. Group by `anthropic.session.id` to gather the whole session, with all its threads, across traces. To show a single thread, group by `gen_ai.conversation.id`, which holds the session thread ID.